To avoid anchoring, where early opinions sway the rest, interviewers put their scores on the table before any discussion starts. The group then spends its time on competencies where those scores diverged, and treats disqualifying signals as a matter apart from the overall score. Anthropic's small-business plugin sets out these post-interview practices in the Debrief Guide, the closing part of the interview guide described by its job-post-builder skill.